**Q: Something broke ten minutes ago in my Claude Code session. If I run `/debug` now, it'll read the logs from when it happened, right?**

Only if you launched with `claude --debug`. Debug logging in Claude Code is off by default, so running the `/debug [description]` skill partway through a session begins capturing logs at that moment and has nothing from earlier. The skill switches on debug logging for the current session and troubleshoots by reading the session debug log. An optional description focuses the analysis:

```
/debug MCP server calls keep failing
```

When you expect trouble, start with `claude --debug` so logging is already on.